A coding bootcamp wants Claude to debug projects that students upload. The platform engineer is wary, because nobody has reviewed that code, and an agent that edits files and runs commands could wander well beyond the submission.

In the Claude API, the text editor tool (`text_editor_20250728`, name `str_replace_based_edit_tool`) and the bash tool (`bash_20250124`, name `bash`) are both client-executed. That means the bootcamp's own application carries out each call, and so it controls which files and commands are accessible.

For an agent operating on untrusted code, the pairing should come with two safeguards. One is a constrained working directory, here the folder holding a single student's project. The other is a command allowlist, a fixed set of permitted commands such as the course's test runner. The engineer enforces both in the code that executes the tool calls.